# Worked example: matching four collections to Voyage AI models

A company wants its Claude-based assistant to retrieve from four collections. Each needs an embedding model, which converts content to vectors for similarity search. Here is how Voyage AI by MongoDB's models map to them.

**Collection 1: the source code repository.** A coding agent will query it. `voyage-code-4` is the latest-generation model optimized for code retrieval and agentic coding. An older script names `voyage-code-3`, its previous generation. Like `voyage-3-large`, `voyage-3.5` and `voyage-3.5-lite` (the predecessors of `voyage-4-large`, `voyage-4` and `voyage-4-lite`), that older model has 32,000 tokens of context and produces 1024 dimensions by default, or 256, 512 or 2048.

**Collection 2: earnings reports.** `voyage-finance-2` is optimized for finance retrieval and RAG (retrieval-augmented generation). Its context is 32,000 tokens.

**Collection 3: supplier agreements.** `voyage-law-2` targets legal retrieval and RAG. Its context is only 16,000 tokens, so an input sized near the finance model's limit would be too long here. Both domain models belong to the previous-generation list and produce 1024-dimension vectors only.

**Collection 4: training material with text, images and video clips.** `voyage-multimodal-3.5` can vectorize all three when they are interleaved. It has a 32,000-token context and supports 1024 (default), 256, 512 and 2048 dimensions.

**Methods.** Collections 1 to 3 use text models and are embedded with `embed()`. Collection 4 uses a multimodal model, so it needs `multimodal_embed()`. Every chosen model can produce 1024-dimension vectors, either as its default or as its only size.